Scheduled, in Claude's sidebar, is one of two places to confirm that a course reminder was set. The other place is the learner's calendar. AI Fluency for Scientists (beta) on Claude Academy makes this check the last step of its "Set a daily reminder" lesson: the learner finds the first reminder in the calendar or under Scheduled.